An AI assistant helping with a task may need to know a file's newest version, how the file has changed, and whether it has been approved. Supplying those three pieces of information during the work is the job of Rockhopper MCP, an entry in the Claude marketplace on claude.com. The files it exposes to the assistant are governed spreadsheets, presentations and documents belonging to the team.